Before launching a genealogy research assistant on Claude Fable 5.2, a solo developer sets aside an afternoon to rewrite the tool that starts helper agents, just in case. The tool has a plain description, nothing else in his prompts asks for delegation, and his logs show few helpers.

He can likely skip the rewrite. A subagent tool's description should change only if Claude Fable 5.2 starts more subagents than the tasks need. A new description is most useful when two things hold: the harness already invites delegation, and subagents make up a large share of token use. A plainly described tool, with no other prompts requesting delegation, likely doesn't need one.

If over-delegation shows up later, he should first review any lines in the system prompt, skills, or agent files that tell the model to delegate.